The originating IP address and the connector's identity are among the details logged whenever Claude acts on a user's files through the connector for Voltn, a European file sharing platform. The Claude marketplace listing for the Voltn connector states that every such action goes into Voltn's audit trail.